**Q: Once the Word XML passes its check in a DOCX-editing Agent Skill, are we finished?**

Two steps remain: rebuilding the file and testing it. Anthropic's example document-editing Skill starts with changes to `word/document.xml`, then checks them right away:

```bash
python ooxml/scripts/validate.py unpacked_dir/
```

A failure means reviewing the error message, fixing the XML and running that command again. Only after validation passes does the Skill have Claude rebuild the .docx from the unpacked directory:

```bash
python ooxml/scripts/pack.py unpacked_dir/ output.docx
```

The last item in the process is "Test the output document." The full order is edit, validate, fix and revalidate if needed, pack, and test, so a passing validator is the condition for packing and not the end of the workflow.